**Q: How should I rework the Makefile in riv2025-long-horizon-coding-agent-demo so nobody runs it with the original author's account values by accident?**

LEARNINGS.md in Anthropic's archived riv2025-long-horizon-coding-agent-demo repository recommends two changes. First, remove the account-specific defaults and replace them with an empty string or a sentinel (a marker value) like `REQUIRED_OVERRIDE`, so that `make` fails loudly when a variable is not set. Second, add a `check-config` target that validates all required variables before the sensitive targets run: `launch`, `update-runtime-env` and `reset`.

Its example pattern makes the default itself an error with instructions:

```makefile
AGENT_RUNTIME_ID ?= $(error Set AGENT_RUNTIME_ID in your environment or Makefile.local)
```